A code reviewer who sees an Opus 4.5 string with a date suffix in one service and a string without one in another may wonder whether both are valid on the Claude API. They are. The dated form, `claude-opus-4-5-20251101`, is the model ID, and the undated form, `claude-opus-4-5`, is its alias. Each selects Claude Opus 4.5, a deprecated model that retires on January 22, 2027, so the reviewer should flag both services for that deadline.